The grow-big-cartel-email-signups skill, included in the Claude marketplace plugin BigCartel Sales & CRO Skills - Automations.app, helps a Big Cartel shop grow an opted-in email list. It covers optional inline or popup forms, launch alerts, consent and welcome drafts. Poptin installation planning is also part of the skill, but only when the merchant chooses it.